Identical prices, rate limits and default effort mean that most steps written for leaving Claude Opus 5.5 also serve a Messages API project on a neighboring version. That project should settle four questions first. Will conversations keep their thinking blocks across a model switch? Is the named fallback model still permitted? Do structured outputs schemas fit the lower limits? Does the code already pass the prefix check for edited earlier turns? Those four are specific to moving from Claude Opus 5.6 to Claude Fable 5.2.